The step from Claude Opus 4.7 to Claude Opus 4.8 lowered cost and left accuracy where it was. Anthropic ran each model once at its shipped defaults, between August 17 and 19, 2026, and counted results over 478 problems from the SWE-bench Pro coding benchmark. Both solved the same share of tasks. Priced the way a Claude Platform customer is billed, Opus 4.8 cost 14% less per solved task. The subset's scores cannot be compared with the public leaderboard.